**Answering "how much will this eval cost?"**

Two tempting answers to that question are both discouraged for a Claude app. One is to guess tokens per case, which regularly lands 3-10× away from the true count. The other is to survey old logs and extrapolate from them. A grounded figure comes from a minimum of one measured run: take the `usage` values it produced and scale them. That measured run is the pilot, and giving a number without one is the failure mode called guessing at cost.